**`IZoomVideoSDKCanvas` and `subscribeWithView`**

`IZoomVideoSDKCanvas` is the Canvas API object in the Zoom Video SDK for Windows, obtained from `user->GetVideoCanvas()`. Its `subscribeWithView` method takes a window handle, an aspect option and a resolution, and a return value of `ZoomVideoSDKErrors_Success` means the SDK is rendering to that window. `unSubscribeWithView(hwnd)` is called when done. Self preview and remote users follow the same subscribe pattern.

```cpp
IZoomVideoSDKCanvas* canvas = user->GetVideoCanvas();
if (canvas) {
    ZoomVideoSDKErrors ret = canvas->subscribeWithView(
        hwnd,
        ZoomVideoSDKVideoAspect_PanAndScan,
        ZoomVideoSDKResolution_Auto
    );
    
    if (ret == ZoomVideoSDKErrors_Success) {
        // SDK is now rendering directly to your window!
    }
}

// Unsubscribe when done
canvas->unSubscribeWithView(hwnd);
```